The director of a small tenants' association is being urged by donors to adopt AI quickly. She would like an example of a membership group that studied the idea with its members before committing.

The National Domestic Workers Alliance (NDWA) took that route before settling on AI for Ask Aya, its support tool built on Claude. Chief Strategy and Impact Officer Alistair Stephenson told Anthropic that NDWA gathered a cohort of members from its home care council and visited San Francisco, nearly two years before the interview, to meet technology leaders. The group arrived with prepared questions about AI and domestic work: what are the opportunities, and what are the harms? According to Stephenson, NDWA went through research, worker organizing, and governance just to reach the question, rather than presupposing that AI was "some kind of silver bullet."